The enterprise proposal executive summary example in Tribe AI's Brand Voice plugin for Claude Cowork changes three things in its enforced version. It opens with the client's own metrics, such as lead volume and conversion rate, rather than "we are pleased". It drops filler so that every sentence carries information. It also gives specific numeric outcomes and a clear implementation timeline, as in the fictional line "Implementation takes 3 weeks." The annotations call these changes Data-driven, Direct and Confident, in that order.